**Am I right that the worker inside an openshell-policy sandbox has nothing but a session token?**

That's right. The openshell-policy architecture in anthropics/claude-quickstarts gives each Claude Managed Agents session one NVIDIA OpenShell sandbox. Inside it, `ant beta:worker run` holds only the session token, which `on-work.sh` passes on stdin, and it reaches only the session's own API routes. The sandbox also contains a supervisor with an L7 proxy, covering Landlock, seccomp and OCSF events. The third piece is the agent's bash and file tools, which send proposals for network rules to the supervisor via `policy.local`.